Which workspace, which region and, for key-based access, which key: a Claude Platform on AWS SDK client can take all three answers from the environment. A region such as `us-west-2`, matching the workspace's region, goes in `AWS_REGION`. An ID such as `wrkspc_01AbCdEf23GhIj` goes in `ANTHROPIC_AWS_WORKSPACE_ID`. If the client uses API key authentication in place of SigV4 (AWS Signature Version 4) signing, the key goes in `ANTHROPIC_AWS_API_KEY`.